The moment at which an end user deleted a project can be read from the project details that the Claude Compliance API returns. If no such deletion happened, the value is null instead of a date-time string. Projects made up of remote sessions, marked by `is_coordinated` being true, report null in every case. The timestamp in question is named `deleted_at`.